**The stub that triggered extra searches**

An electronics parts assistant queries datasheets with several sub-queries at once. To shrink the tool result sent to the Claude API, a developer kept the list-per-query layout and replaced each duplicate excerpt with a short stub: "already shown above". Is that a sound saving?

It is a risky one. Faced with such a pointer, the model may search again, which spends more tokens, or it may drop facts it needed, such as a voltage rating that sat in the replaced excerpt.

The safe way to deduplicate one search result is to merge the lists: print every passage once in full, tag it with all the queries that returned it, and retain the label Claude uses to cite it. Earlier turns' results stay untouched. If duplicates make up only a small share of input tokens, leave the format alone.